One interactive login cannot span two Claude Platform workspaces, since its token belongs to a single organization and at most one workspace. A developer who maintains agents in two workspaces from the Anthropic CLI (`ant`) therefore keeps two saved logins, called named profiles, with one dedicated to each workspace. No profile has to exist beforehand. The login command makes a missing profile as part of signing in:

```sh
ant auth login --profile <name>
```

Repeat it with a different name for every additional workspace.